Cutting off Claude's use of an OAuth 2.0 authorization server takes effect in about a minute, across both running and new Claude Tag threads, and drops the connection from its access bundle. It doesn't invalidate tokens on your side: anything your server already issued remains good with that server until expiry, although Agent Proxy throws away the token it was holding. To do this, find the server in the **Authorization servers** table, click **Remove** in its row, and confirm with **Remove server**.